Anthropic's Claude Cowork deployment guide pairs each function with a first use case and measures of success. For Legal, it suggests NDA (non-disclosure agreement) review and redline against the team's playbook, measured by review turnaround time and queue depth. Finance starts with variance analysis with root-cause commentary, measured by time from close to narrative and analyst hours per cycle. Sales begins with pre-call research and brief generation, measured by prep time per call and rep-reported confidence.